# Choosing claims for a per-agent access policy

Suppose that you run a ticketing MCP server, and a customer wants only some of their agents to reach it. Those agents run in Claude Managed Agents and present workload authorization grants (beta, available by request), which are JWTs that your authorization server verifies before issuing an access token. The claims offer several levels of precision.

**Whole organization.** Anthropic sets `iss` to the customer's issuer URL, such as `https://identity.anthropic.com/issuers/iss_abcdefghijklmnopqrstuv`. The trailing ID is opaque, and `tenant` repeats it. Checking only the issuer lets in every agent in that organization.

**One workspace.** `workspace` is the ID of the workspace that the session runs in. Anthropic sets it, along with `platform` (`managed_agents`), the time claims `iat`, `nbf` and `exp`, and the unique ID `jti`.

**One agent.** `agent_id` names the agent that makes the call. For an inline agent or an outcome evaluation, it holds the ID of the session's agent instead. Anthropic builds `sub` from `tenant` and `agent_id`, and the pair of `iss` and `sub` is how you identify an agent.

**One account on your side.** `aud_tenant` is your identifier for the customer's account, for example `acme-prod`. It appears if the customer's credential includes one, and you need to confirm that the account belongs to the customer that `iss` identifies.

The customer sets `aud_tenant` and two other claims. `scope` is the scope configured on the credential, if any. `nickname` is the agent's name, cut to 64 characters and sometimes missing, and it must not be used for authorization.